**Q: How can I verify that my self-hosted Claude Managed Agents server isn't contacting anything unexpected?**

Compare an expected list against real traffic. First, write down the hosts your deployment uses for each kind of destination the server is known to reach: the inference provider that answers model calls, the database, credential-issuing and model-listing services, allowed MCP servers and Git hosts, OAuth authorization servers and token endpoints, and anything optional you configured, such as an OpenTelemetry collector, single sign-on identity providers, or a secret manager. Then open your egress proxy or firewall log and search for any host not on that list. This check concerns the server. Workers, which run agent tools in sandboxes, have their own network access.